The first remote is the default whenever the MCP Inspector CLI connects with `--server-card` to a Server Card (a server's JSON description) that offers several. To reach an HTTP or SSE remote specifically, state the type, and the earliest entry matching it is chosen. Asking for a type the card lacks ends the run with exit `1`. The values `http` and `sse` are passed through `--transport`:

```bash
mcp-inspector --cli --server-card https://example.com/mcp/server-card \
  --transport http --method tools/list
```